**Fixing a leftover entry without dropping the others**

After the update that requires approval, one tool may still display a different permission policy when you fetch the agent again. That read is the check to run on an existing agent in Claude Managed Agents on Amazon Bedrock, a beta feature. The fix is another update, and it can't contain the corrected entry alone: it overwrites the agent's `tools` (`Tools` in C# and Go), so a disabling entry that goes missing can turn its tool on. Resend all that you want kept, and give the stray `configs` (`Configs`) entry this policy:

```json
{"type": "always_ask"}
```